**Worked example: finding the way back to a Claude Code session**

A team runs Claude Code three ways: locally through a wrapper script, in cloud sessions, and in SDK mode. Each needs a route back to earlier work.

**Local sessions.** Developers type `mytool`, a wrapper script that starts Claude Code. At exit they were shown `claude --resume <session-id>`, which names `claude` and not their wrapper. One added line changes the hint:

```bash
export CLAUDE_CODE_RESUME_HINT_COMMAND=mytool
claude "$@"
```

On Claude Code v2.1.323 or later, a local session now ends with `mytool --resume <session-id>`. The name has to fit the pattern `^\w[\w-]*$`, so `my-tool` works and `./mytool` would be ignored. Putting the variable in a settings file's `env` block would be ignored as well.

**Cloud sessions.** The team wants its output to point to the transcript that produced it. Nothing has to be configured, because Claude Code fills `CLAUDE_CODE_REMOTE_SESSION_ID` automatically in cloud sessions with the ID of the current session. A script reads it and uses the ID to construct a link back to the session transcript. `CLAUDE_CODE_REMOTE`, set automatically to `true` in a cloud session, tells a hook or setup script whether it is in one:

```bash
if [ "$CLAUDE_CODE_REMOTE" = "true" ]; then
  echo "Session: $CLAUDE_CODE_REMOTE_SESSION_ID"
fi
```

**SDK mode.** Here the problem is a session that ended partway through a turn. Setting `CLAUDE_CODE_RESUME_INTERRUPTED_TURN=1` makes Claude Code resume automatically, and the model continues without a second copy of the prompt from the SDK. The team switches this off in SDK mode by removing the variable or giving it the value `0`.